No GitHub credential belongs in the agent definition when wiring GitHub MCP into Claude Managed Agents (beta); authentication comes from a vault at session time. What the agent needs is the server address, `https://api.githubcopilot.com/mcp/`, declared under `mcp_servers`, plus a tool of type `mcp_toolset` whose `mcp_server_name` matches. TypeScript:

```ts
const agent = await client.beta.agents.create({
  name: 'GitHub Agent',
  model: 'claude-opus-5-6',
  mcp_servers: [
    { type: 'url', name: 'github', url: 'https://api.githubcopilot.com/mcp/' },
  ],
  tools: [
    {
      type: 'agent_toolset_20260401',
      default_config: { enabled: true, permission_policy: { type: 'auto' } },
      configs: [
        { name: 'web_fetch', enabled: false },
        { name: 'web_search', enabled: false },
      ],
    },
    { type: 'mcp_toolset', mcp_server_name: 'github' },
  ],
});
```